Before an eval has run, nobody knows how much quality a Claude API application gives up by lowering effort or moving to a different model. Savings from these tradeoffs therefore go into a cost plan as a span from low to high. To build the span, find the largest concentrations of spend and read them against the published cost-versus-quality curves on Anthropic's Cost Optimization page. What results is the effort/model ceiling for that workload.